A personal or service account API key can be scoped to the organization. When a Rust application calls the Claude API through the beta Anthropic Rust SDK with a key of that kind, its requests must also identify a workspace. The workspace ID goes in a request header, and that header's name is `anthropic-workspace-id`.